While chasing a connection fault, a Go developer wants verbose protocol tracing on the production process that dispatches Claude Managed Agents (CMA) sessions.

Wherever `cma-dispatcher` runs with real credentials, `GODEBUG` must not contain `http2debug=1` or `http2debug=2`. With either value, Go writes to standard error every header of each HTTP/2 request sent, values included, and up to 256 bytes of each body chunk received. The environment key, the Kubernetes token and work item secrets can then reach the log. Under `preflight`, that token is the kubeconfig's, if it uses one.

`http2debug=2` adds received headers and up to 256 bytes of each sent chunk, exposing pod tokens, assignment nonces and the start of each work item handed out.

While the setting is on, `serve` and `preflight` log a startup line beginning:

```
level=WARN msg="GODEBUG http2debug is on:
```